**Q: I figured `server_tool_results` under `web_fetch` referred to results from my MCP servers. Correct?**

No, "server" there doesn't refer to MCP servers. In the `web_fetch` config of a Claude Managed Agents agent, `url_sources.server_tool_results` concerns two tools: `web_search` and `web_fetch` itself. It controls which of those two tools' results contribute URLs that may be fetched.

The value is a `BetaManagedAgentsWebFetchURLSourceToolFilter` or null. Null indicates that it was not set, and both tools' results are then allowed, so URLs found in search results and URLs found in earlier fetch results both count. You can read the field in the `agent_toolset_20260401` toolset of the agent that Create Agent returns (`POST /v1/agents`, in beta, with `managed-agents-2026-04-01` in the `anthropic-beta` header).